A site quality lead runs her morning meeting from an online list of open corrective actions. After an investigation finishes, she needs to know whether that list really reflects the new findings.

The `root-cause-capa` skill in Anthropic's Claude for Manufacturing plugin sets a strict test for this page, titled "<Site>: Quality Register". Claude is told to report it as updated only when the publish returned a URL in that run. Otherwise the page is offered in the conversation with the line *"The Quality Register was not updated: [reason]."* It is never described as "shared."

The page is updated in place, and nothing is written to a system of record. In the plugin's numbered workflows, the register closes Chain 2 and is one of two pages that Chain 5 produces from one run. The other is the Supply Chain page, which belongs to the `supplier-quote-request` skill.